Optional changes in the "Ship Your First Managed Agent" workshop, meaning edits to its prompt, skill or memory-seed files, take effect on the next dashboard rerun or `check.py` run. Each kind produces a different Claude Managed Agents resource: a changed prompt becomes a new agent version, a changed skill folder becomes a new skill version, and a changed `memory-seed/` becomes a freshly seeded memory store. Sessions already running keep what they started with, so seeing a change requires starting a new session.